**Q: I'm setting up the LSEG plugin from Anthropic's financial-services repo. Do I need a separate connector for bonds, another for FX, and so on?**

No. The LSEG Financial Analytics Plugin, a partner-built plugin in the anthropics/financial-services GitHub repository, connects to one thing: the LFA MCP Server. That server provides financial analytics tools from LSEG, the London Stock Exchange Group. Every tool the plugin uses, whether for bond pricing, FX rates, yield curves, swaps, options or volatility surfaces, is served by this single MCP server. No additional connectors are needed.